# A custom tool call as a state machine (Claude Managed Agents, C#)

A custom tool is one that the client executes for a Managed Agents session (beta). Each call moves through a few states, driven by events on the session's stream. The client keeps two collections: `approved`, a dictionary of calls that it has allowed, and `closed`, a set of call IDs that have a result.

**Arrival.** A `BetaManagedAgentsAgentCustomToolUseEvent` is handled only under the guard `when !closed.Contains(call.ID)`, because the server's result can appear on the stream before the call does. For an open call, `e.EvaluatedPermission?.Raw()` selects the next state.

| Permission | Transition |
|---|---|
| `"allow"` | Running, immediately |
| `"ask"` | Get a decision, send a confirmation, and store the call in `approved` if allowed |
| `"deny"` | No client action, since the server answers |
| Anything else, null included | Throw, and don't run the tool |

**Waiting.** An allowed call stays in `approved` after the confirmation is sent, as a queued confirmation can still be dropped. Two events can move it out. `Run` is the client function that executes the tool.

```csharp
case BetaManagedAgentsUserToolConfirmationEvent echo when echo.ProcessedAt != null:
    if (approved.Remove(echo.ToolUseID, out var confirmed) && echo.Result == "allow") await Run(confirmed);
    break;
case BetaManagedAgentsUserCustomToolResultEvent result:
    approved.Remove(result.CustomToolUseID);
    closed.Add(result.CustomToolUseID);
    break;
```

The first event starts the tool. The second cancels the pending run, because a result already exists.

**Running.** Both exits from this state send a `BetaManagedAgentsUserCustomToolResultEventParams`. On success it holds the output in a `BetaManagedAgentsTextBlock`, or "(no output)" when `string.IsNullOrEmpty(text)`, with `IsError` false. On an exception it holds a failure message for the agent to read, with `IsError` true.